**An extra sentence in one prompt, none in the other**

"Clearing also deletes any comment that couldn't be loaded" is added for a member whose refusal was about an unloaded comment, with "reason" used for an accepted risk on an automatic or information-only control. A member whose organization cannot see the comment gets no mention of it, although clearing deletes it too. This difference appears in the clear confirmation on the Security posture page in claude.ai, which in most cases depends on the refusal message.